A platform's own encryption key, optional in Enterprise Frontier Safeguards (EFS, in beta) on Claude Models on Google Cloud (Google managed), has to stay reachable for requests to keep working. If it becomes unavailable, refusals can begin within about an hour for the end customers who use it. They can apply to any Claude model, which is wider than a bucket outage, where only the models that EFS covers are refused. Refusals can continue until the key works again.